The `mcp.allowed_hostnames` setting in self-hosted Claude Managed Agents names the allowed hosts and ports, and it must never include a port where a service trusts requests from your network. Before you add hosts for workload authorization grants (beta, per-agent OAuth tokens), have the owners of both the authorization server and the MCP server confirm that no port needed for grants has such a service. If either can't, the standard setup steps don't cover your case, so stop.